An automated test suite for a bookkeeping app should run the "export to spreadsheet" flow against every Opus, Sonnet, and Haiku model that can use Anthropic's Excel package. The QA engineer needs the exact model IDs for the test matrix.

The Excel package is the `xlsx` Agent Skill, a pre-built folder of instructions, scripts, and resources used through the Messages API. In those three families, Agent Skills through the API support:

- Opus: `claude-opus-5-6`, `claude-opus-5-5`, `claude-opus-5`, `claude-opus-4-8`, `claude-opus-4-7`, `claude-opus-4-6`, `claude-opus-4-5-20251101`
- Sonnet: `claude-sonnet-5-6`, `claude-sonnet-5-5`, `claude-sonnet-5`, `claude-sonnet-4-6`
- Haiku: `claude-haiku-5-5`, `claude-haiku-4-5-20251001`

That makes thirteen rows. Two of the IDs carry date suffixes and should be copied in full. Each test request lists the Skill in `container` and includes the code execution tool in `tools`, since Skills require it.